David Zito, President Performance Services at Premier, is quoted on Anthropic's Claude healthcare solutions page. In his words, "Claude handles the complex healthcare workflows our teams deal with daily accurately and securely." He reports effects on two groups at Premier: engineers are shipping faster, and consultants are delivering insights with unprecedented speed. Zito ties these gains to Premier's scale, calling the combination of capability and velocity critical for a company that serves 4,400+ healthcare organizations.